**Can the Activity Feed tell me whether my Claude Tag API request was the first to configure a Slack channel?**

Look for `is_virtual` in the `updated_fields` of the `ccr_agent_updated` event. It sits beside the changed settings but names no setting. It means nobody had stored a setting or attached a Bundle on that channel or workspace before your request.

Two things don't count as stored settings for this purpose:

- The starting model of a code channel, which is a channel started from another channel
- A reply mode that a person chose in Slack, even when a read returns it

A channel with only those can still produce `is_virtual`. The Claude Tag API is in beta, for Claude Enterprise organizations only.